**Cmd+Option+M (Ctrl+Alt+M) on commented text in Claude Docs**

Cmd+Option+M, or Ctrl+Alt+M on Windows, opens the comment at the cursor in Claude Docs when the cursor is in commented text and nothing is selected. Focus moves to the comment, and Escape puts the cursor back where it was. If the same words carry several comments, pressing the shortcut again from the text opens the next. On some Windows keyboard layouts, such as German, Russian, and Greek, Ctrl+Alt+M still comments on selected text but doesn't open the comment at the cursor; use the comments beside the text there.